A progress view for dynamic workflows in a multiagent Claude Managed Agents session can show, run by run, which ones are held up by the spending cap. Every run that the session budget pauses announces it with an event, and announces again when it gets going after the budget is raised or removed. The view marks a run as paused on `workflow_run.status_idle` and as active again on `workflow_run.status_running`.